**Q: My grader rejects some correct answers, sure, but it's the same grader for both prompt variants in my Claude API eval. Doesn't the error cancel out?**

You can't count on that. A grader that often marks correct outputs wrong has blind spots, and the eval then partly measures which variant happens to match them instead of which variant is better.

Picture an exact-match grader that accepts `4` and rejects `4.0`. If one prompt tends to yield `4` and the other `4.0`, the first wins although both are right.

Read a handful of the outputs marked wrong. If more than roughly one in ten look like grader errors, repair the grader before any full pass.